**How to Set Up CrowdSec with the CrowdSec Skill for Claude**

The CrowdSec skill in the Claude marketplace is driven by natural-language requests: you describe what you need. It installs, configures, manages and debugs the CrowdSec Security Engine from your terminal, whether the engine runs on bare-metal/systemd, in Docker or in Kubernetes.

1. **Install the engine and a bouncer.** One of the example prompts in the listing is "Install CrowdSec and set up the nginx bouncer". Bouncer deployment is covered for seven targets: iptables, nftables, nginx, traefik, caddy, haproxy and apache.
2. **Move over from fail2ban, if you use it.** The suggested wording is "Migrate my fail2ban setup to CrowdSec".
3. **Enroll in the Console.** For a cluster, the example reads "Enroll my Kubernetes cluster in the CrowdSec Console".
4. **Turn on WAF/AppSec.** Ask with "Enable the WAF/AppSec component for my web app".
5. **Check the result.** The prompt "Check CrowdSec health and show me current metrics" requests a view of the engine's state.

If detection later seems to be missing something, a question works as a request too, such as "Why isn't CrowdSec detecting SSH brute-force attacks?"

Expect to be asked for confirmation at certain points. The listing states that the skill enforces safety confirmations before destructive operations, and it gives two examples of these: purging all decisions and mutating firewall state.